**Q: I've been buying parts for years and suppliers always quote however they like. Why does the `supplier-quote-request` skill make such a point of dictating the reply format?**

This skill, in Anthropic's Claude for Manufacturing plugin, calls its mandated bid format "the highest-leverage line in the whole package." The format, set in Step 6, requires suppliers to give items such as unit price at each quantity, tooling price and lead time in a fixed structure.

The skill argues that without the format three suppliers reply in three shapes, and the buyer has to normalise all three by hand before comparing anything. At that point the comparison is partly the buyer's own reconstruction. The skill describes the aim as making returned bids comparable by construction.